**`/init` plus a tour prompt**

`/init` followed by a request for a tour is the Claude Code sequence for onboarding to a new repository:

```
> /init
> give me a tour of this codebase — where's the entry point, how is it structured, what should I read first
```

The first line scans the project and writes a `CLAUDE.md` file summarizing build commands, architecture and conventions. The second produces a guided walkthrough of the project structure. For the rest of that session, the project context remains loaded.